**Verifying which agent made an MCP call**

A system that receives MCP calls may need to confirm the identity of the agent behind each one. A self-hosted Claude Managed Agents server can support that check by attaching a signed token with a short lifetime to the call. This optional capability goes by the name agent tokens and is exclusive to self-hosted servers.